**Q: Our front end is React. Does Zoom offer anything ready-made for its Video SDK, or do I write my own wrappers?**

There is an official library, `@zoom/videosdk-react`, for the Zoom Video SDK. It provides four hooks:

- `useSession`
- `useSessionUsers`
- `useVideoState`
- `useAudioState`

It also ships two pre-built components, `VideoPlayerComponent` and `ScreenSharePlayerComponent`.

The Zoom plugin's video-sdk/web skill, in Anthropic's knowledge-work-plugins repository, sends React developers to `examples/react-hooks.md` for this library. Its table of official sample repositories lists the React SDK as `videosdk-react`, at https://github.com/zoom/videosdk-react.